# Reporting early and late tool failures to Claude: a comparison

A database migration tool can fail in its first second or its tenth minute. On the Claude Messages API, async tools cover the slow case: the application replies with `status: "running"` and follows up later. A tool's definition never declares it async, so the application decides call by call. This one goes async only if the migration is unfinished after a few seconds. Alternatives are doing so for every call, or letting Claude choose through a custom input like `run_in_background`.

**Early failure.** The error is known before anything was sent, so it becomes the first result:

```json
{ "type": "tool_result", "tool_use_id": "toolu_01", "status": "failed", "content": "Cannot connect to the database." }
```

Every tool that the application runs may use `failed` or `completed` on a first result, and such a call doesn't depend on the wait tool being declared.

**Late failure.** The call already has a running result, so `tools` must contain the wait tool (`wait_20261101`), which Claude calls when it has nothing else to do or say. If Claude called `wait`, the next `user` message carries both the wait answer and the late result, a second `tool_result` for the migration call:

```json
[
  { "type": "tool_result", "tool_use_id": "toolu_02", "content": "A result arrived." },
  { "type": "tool_result", "tool_use_id": "toolu_01", "status": "failed", "content": "Migration m-12 failed at step 4." }
]
```

The answer to `wait` is an ordinary `tool_result`; it can't have `status: "running"`.

In both cases the `failed` block needs `content` that is text and not empty, the rule that also governs `is_error: true`.